Questions like "What files have I worked on in the last week?" or "Who is this document shared with?" draw on Claude's ability to list recent Drive files and check a file's details and sharing. Claude can also search the Drive and read what a file contains, though a very large file of any type may arrive only in part. These abilities come from the Google Drive connector and apply in a conversation where the user has turned it on.